A drafted fix, a briefing and a postmortem draft are three things Claude produces in an incident scenario that Anthropic set in a Slack channel. The fix arrives as a pull request, with the merge left to a person. The briefing goes to a responder who shows up late to the incident, and the postmortem draft is ready and waiting. Anthropic described this demo for its webinar "Claude Tag on-call," about Claude Tag, its Slack teammate.